A Claude user who needs to find someone's professional email address, verify an address, search for contacts by domain, or enrich data about a company or person can do these things without leaving Claude through a marketplace plugin. That plugin is Hunter, whose listing page is claude.com/marketplace/plugins/hunter. The listing's short summary reads: "Find and verify professional email addresses, search contacts by domain, and enrich company data -- directly in Claude."